**One of my MCP tools is slow when a Claude Managed Agents session calls it. How do I tie my server's log line to the exact call in Claude's trace?**

Log the `traceparent` that your MCP server receives. From December 15, 2026, that trace context value referenced an MCP client span in API tracing. The Claude API created one such span for each request or notification that it sent to your server, for example `initialize`, `tools/list`, and `tools/call`. The `traceparent` that arrives with a slow `tools/call` therefore points to the span for that single request.

Coverage applied in Managed Agents sessions and on the Messages API.